An email arrived at a small design studio welcoming it to a stock-photo site that nobody remembered joining. The studio's mood-board agent had been gathering image references the night before.

An agent in Claude Managed Agents (beta) acts on behalf of the developer who runs it. When its cloud environment uses `unrestricted` networking, sandbox code can send requests to any internet host outside a general safety blocklist, and its actions there can create accounts and records. They can also break a site's terms of service.

The developer can narrow where this is possible by listing approved sites under `limited` networking:

```json
{
  "type": "limited",
  "allowed_hosts": ["photos.example.com"]
}
```

Listed hosts still accept any request from the sandbox, and `bash` commands run unapproved under the default `always_allow` permission policy. Setting that policy to `always_ask` or `auto` is the other control worth considering.